At most two concrete revisions are offered to a teacher once a formative math check is delivered, such as a constructed-response version, another item probing the same idea within the standard, or a shift in rigor level. The offers must come from what the check actually is, and they replace an open-ended "let me know if you want changes." An accepted revision leads Claude to rewrite the student file and teacher guide and check in once more. This is Step 7, Close, of k12-check-for-understanding in Anthropic's k12-teacher-skills repository.